**Checking browsers, privacy and cookies for Zoom cobrowse sessions**

Privacy and cookie constraints may affect Zoom cobrowse sessions, so they should be tested, and a developer should also validate the matrix of browsers that the integration supports. That guidance comes from the browser compatibility troubleshooting page of the cobrowse-sdk skill, which belongs to the partner-built Zoom plugin for Claude in the anthropics/knowledge-work-plugins repository on GitHub. In the page's own words: "Validate your supported browser matrix and test privacy/cookie constraints that may affect sessions."